On-call staff at a courier-dispatch company keep asking why a running server sometimes reports that it shouldn't get traffic. Their developer is documenting the readiness probe of the self-hosted Claude Managed Agents server, and two settings belong in the write-up.

The first concerns shutdown. After a stop signal, the server keeps serving for the length of `server.shutdown_delay` while the probe answers `not_ready`. The default is `0s`, and the maximum is `5m`.

The second concerns the inference provider, the service that receives the server's model calls. While the provider rejects the server's credential, the probe answers `503`, provided that `health.upstream_affects_readiness` is still at its default of `true`.

```yaml
server:
  shutdown_delay: 30s
health:
  upstream_affects_readiness: true
```

Under this file, `not_ready` for 30 seconds during a release is expected, whereas a `503` outside of one is a reason to check the inference credential.